Declan runs operations for a catering company. A connector, the link between Claude and an outside service his team uses, isn't behaving in his Cowork tasks. He guesses it is being blocked and enters the service's domain under **Add a website**. Nothing changes.

That list was the wrong place to look. Cowork's network settings decide what shell commands in the task's virtual machine (VM) can reach. They don't apply to connectors, desktop extensions or local Model Context Protocol (MCP) servers. Entering a domain in **Add a website**, or in **Additional allowed domains** on Team and Enterprise plans, doesn't alter what any of them can reach.

One exception is worth checking. MCP servers that a plugin adds, including the plugin's connectors, are usually outside the VM, but in some setups Claude might start them in the VM or contact them from it. The network settings then do apply.